A help desk technician, Sam, has two tickets about the same symptom. One employee on Windows and another on a current Mac each renamed a folder connected to a Claude cloud session, and neither was asked whether to keep using it. The Mac user updated Claude Desktop only yesterday.

The Windows case comes down to platform. Claude Desktop's prompt to keep a renamed or moved folder connected needs macOS 14 or later. It doesn't appear on Windows, Linux, or macOS 13 or earlier.

The Mac case comes down to history. If the folder was last connected with a version of Claude Desktop that doesn't have this prompt, the app doesn't ask, even after an update.

Sam can give both employees the same instruction: Claude can't reach the folder until they connect it to the session again from its new location.